**I just created an Entra app for our Claude Desktop bootstrap server, and the tokens have an `sts.windows.net` issuer. What did I misconfigure?**

Nothing yet; that is the default. A new Microsoft Entra app registration issues v1-format access tokens, where `iss` is `https://sts.windows.net/TENANT/` and `aud` is `api://CLIENT_ID`. A bootstrap server (the endpoint returning each user's Claude Desktop configuration) written for v2 tokens expects `https://login.microsoftonline.com/TENANT/v2.0` and the client ID instead.

Open the registration's **Manifest** and set the accepted-token-version field to `2`. Depending on the manifest view, the portal shows it as `accessTokenAcceptedVersion` or `api.requestedAccessTokenVersion`; set whichever appears. If you cannot change the field, your server must accept both the v1 and v2 forms.